**Decision guide: choosing the California row in the legal-clinic plugin's bands**

Claude for Law School Clinics, the legal-clinic plugin in Anthropic's claude-for-legal repository, checks students' dates against rough California ranges called plausibility bands. They are approximations whose citations must be verified unless a supervisor has replaced them. CCP means Code of Civil Procedure.

**Has the client been served?** For an unlawful detainer (UD) complaint, the post-AB 2347 band is about 10-14 calendar days after service, computed in court days per CCP § 1167 and § 12a; confirm against the current rule. For any other complaint, the answer is about 30 days after service (CCP § 412.20 / § 430.40; confirm). A demurrer or motion to dismiss, filed in lieu of an answer, is also about 30 days (CCP § 430.40).

**Is the case past judgment?** A UD motion to stay runs on emergency timelines of about 5 calendar days (CCP § 918, local rules). A civil notice of appeal is about 60 days after notice of entry (California Rules of Court 8.104); confirm whether notice served or mailed is the trigger. A small claims appeal, with limited de novo scope, is about 30 days after the clerk mails notice of entry (CCP § 116.710).

**Is the client bringing a claim?** Match the claim to its period:

- Oral contract: about 2 years from breach (CCP § 339).
- Personal injury: about 2 years from injury, complicated by the discovery rule (CCP § 335.1).
- Fraud: about 3 years from discovery (CCP § 338(d)).
- Written contract: about 4 years from breach (CCP § 337).
- Fair Employment and Housing Act (FEHA) right-to-sue lawsuit: about 1 year from the Civil Rights Department (CRD) notice (Gov. Code § 12965), though older accrual rules may apply pre-amendment.